A CI system or a teammate's office can be left off the list with nothing at save time to catch it. To avoid that, first gather all of your data centers, CI systems, offices, VPNs, proxies and self-hosted sandbox workers. The reason is that the check run by the IP allowlist settings page (beta, for Claude Platform and Claude Enterprise organizations) looks only at the address you're using at that moment, and ignores servers, colleagues and addresses you use later.